**Q: When a zero-day drops or a supply chain gets compromised, how quickly does Kai's platform respond, and what does the response include?**

According to the Kai case study on claude.com, the cybersecurity startup Kai, using Claude, cut zero-day and supply-chain attack response from days or weeks to a few minutes. Three things happen autonomously in that response: all affected assets are identified, mitigation steps are generated, and threat hunting is launched. The case study also gives an instance of it. When threat intelligence identified a new supply chain attack, Kai delivered a remediation solution within minutes.